A hobbyist keeps his notes loose in his home folder and dispatches a Claude Code background session there from a script. It fails with `The home directory is trusted one session at a time`, which baffles him, since he clearly accepted the trust prompt there yesterday.

That earlier acceptance doesn't carry over. Claude Code never saves workspace trust for the home directory, so agreeing to the trust dialog in a previous session doesn't count for the new one. The message is a variant of the `Workspace not trusted` error.

He has two options. He can run the command from a terminal in his home directory, where the trust dialog can appear and he can accept it. Or he can start the session from a project directory instead.